A dashboard at a school-catering company shows one score for its Claude-powered lunch-menu planner, pulled from a summary field in the eval run's manifest. The developer plans to quote that figure as the outcome of her tuning work.

An aggregate field in a manifest is not trustworthy on its own, since a mixup such as summing where a mean was intended yields a phantom result. In the `/claude-api hillclimb` workflow, the headline number, the one that gets reported, is recomputed from raw per-case results. She opens `results.jsonl`, takes the per-instance values, and calculates the figure from them herself.

The recomputation is one of the checks that must pass before round 1, and it is a fixed step in the process. Catching an aggregation error should not depend on someone happening to notice an odd number.